**Our sticker pack is mostly animated WebP. Since Claude lists WebP as supported, it'll understand the motion, right?**

It won't. Claude reads WebP files, but animation is unsupported, so an animated image is reduced to its first frame and the remaining frames are not used. An animated GIF is handled the same way. If a sticker opens on a nearly empty frame, that frame is what Claude describes.

WebP is one of four formats that Claude's vision feature accepts. These are the formats with their media types:

- WebP: `image/webp`
- GIF: `image/gif`
- PNG: `image/png`
- JPEG: `image/jpeg`

For a base64 image on the Claude API, the matching value goes in the `media_type` field of the `image` block's `source`.